**Q: The Champion Kit plugin allows accept-edits mode, so I figure Claude Code will still prompt me there before anything gets written. Correct?**

Not quite. The Champion Kit plugin's instructions do say to ask before writing a file, such as a `CLAUDE.md` line, a skill, or `ai-maturity-report.html` (the report from `/champion-kit:maturity`). That request comes from the plugin's instructions, however. In accept-edits mode or auto mode, Claude Code itself won't stop the write.

Accept-edits mode is one of the two modes the plugin's README recommends, and in it Claude Code still asks before a tool reads a file outside your working directories. If you want a prompt for every write, use Manual mode (`default`).